**Q: We're budgeting a retrieval feature on Claude Platform. Can I cover embeddings through Anthropic too, or is that a second vendor?**

Plan on a second vendor. Anthropic does not offer an embedding model of its own, so the embeddings, which are numerical representations of text used to measure semantic similarity, have to come from an outside provider.

Voyage AI by MongoDB is one such provider, and it has a wide variety of models and capabilities. It makes embedding models in four categories: general-purpose, multimodal, contextualized, and domain-specific. It also makes rerankers, which take a query and a list of documents and return the documents ranked by relevance. To access Voyage AI models, you create a model API key in MongoDB Atlas.